**We have several automation keys. Can I work out which plugins a particular key created?**

Yes, from `created_by` on each plugin object in the Claude Enterprise Plugins API. A plugin created with an API key records that key's ID:

```json
{"type": "api_actor", "api_key_id": "apikey_..."}
```

List your plugins and match on `api_key_id`. Your code should skip the other shapes cleanly. A person working in claude.ai appears as `{"type": "user_actor", "user_id": "user_...", "email_address": "..."}`, and `email_address` might be `null`. Other actor types might appear, so check `type` before reading `api_key_id`. When no creator is recorded, as with plugins synchronized from Git, `created_by` is `null`.